**I expected a history or redact method directly on the memory store object and can't find one. How is this API divided up?**

History has its own group of calls. For Claude Managed Agents memory stores (beta), the store resource offers `create`, `retrieve`, `update`, `list`, `archive` and `delete`. In the Python SDK these sit under `client.beta.memory_stores`.

A memory version is the immutable snapshot created whenever a memory changes, and versions are handled through `memory_versions`, which has `list`, `retrieve` and `redact`:

```python
versions = client.beta.memory_stores.memory_versions.list(
    store.id,
    memory_id=mem.id,
)
```

Here `store` is the memory store and `mem` is one memory in it. No dedicated restore endpoint exists. To roll back, retrieve the version you want and write its `content` back to the memory.